Working out what has changed since an investigation memo was last drafted comes down to a date comparison: the `date_logged` value on log entries is checked against the date the memo was last updated. The resulting report counts new entries and names new issues, new conflicts and resolved gaps. It then shows which issues in the factual findings are affected, any new credibility-relevant entries, any conclusions to revisit and the new chronology entries for Appendix A. Claude follows this procedure, when a memo already exists, under the internal-investigation skill of the employment-legal plugin in Anthropic's claude-for-legal repository.